Someone who wants to move a local Claude Code session to the cloud has a way to do so in the Desktop app but not in the CLI. In the Desktop app's Code tab, opening the session menu and selecting **Continue in cloud** does it. From the CLI, handoff is one-way: a terminal session that already exists stays where it is, while a cloud session can be brought down into the terminal with the `--teleport` flag.